**How do I let Claude tidy the files on my computer?**

Before Claude can sort anything stored on your machine, it needs permission to reach those files. You give that permission when prompted, choosing either your desktop or a particular folder. The prompt comes as part of starting a new task, and the place to start that task is Claude Desktop, so download that app first if you don't have it. Leave Claude Desktop open afterward, because it is the route Claude uses to get to your files.